Priya streams Claude's responses into a newsroom drafting tool built in PHP. After updating her dependencies in late October 2026, her logs show streamed events with names that her handler has no case for.

This matches a change in the Anthropic PHP SDK. In version 0.60.0, released on 2026-10-20, the client began yielding server-sent events with unrecognized event names. Server-sent events are the individual messages that make up a streamed response. Priya's loop should include a default branch that ignores or logs any event it does not know, so that an unfamiliar name does not break the draft.

If her newsroom also uses the SDK's Google Cloud integration, the same release affects it: 0.60.0 switched that integration to the v1 endpoints and added the organization endpoint.